When a Claude Workload Identity Federation rule covers several workspaces or all of them, the token exchange needs a workspace ID, and otherwise it does not. Passing `--workspace-id` to the `ant` CLI will not supply it, because that flag never gets to the exchange. The working CLI setup is a federation profile containing `workspace_id`, selected by naming it in `ANTHROPIC_PROFILE`. The Claude SDK has no such profile restriction and takes the value from `ANTHROPIC_WORKSPACE_ID`.